Yuki is writing onboarding notes for new designers who use Ubuntu. She has covered downloading and verifying Anthropic's signing key, and now needs the step that tells the package manager where to find the Claude desktop app.

That step registers Anthropic's apt repository, the install source for the Linux app, which is in beta. It is a single command:

```bash
echo "deb [arch=amd64,arm64 signed-by=/usr/share/keyrings/claude-desktop-archive-keyring.asc] https://downloads.claude.ai/claude-desktop/apt/stable stable main" | sudo tee /etc/apt/sources.list.d/claude-desktop.list
```

The command writes one line to `/etc/apt/sources.list.d/claude-desktop.list`. The line names the `amd64` and `arm64` architectures, points `signed-by` at the key saved earlier in `/usr/share/keyrings/claude-desktop-archive-keyring.asc`, and gives the repository address on `downloads.claude.ai`.

Yuki's notes place it after the key check and before `sudo apt update` and `sudo apt install claude-desktop`. Installed this way, the app gets updates through regular system package updates.